Someone writing a homework tutor with a calculator tool treats every unusual ending as a crash, so students lose long explanations that merely ran out of room. The streaming tool runner in the Claude TypeScript SDK (`client.beta.messages.toolRunner` with `stream: true`) calls for a finer rule, based on each turn's `stop_reason`, the field that reports why the turn ended.

Stop the loop on `refusal`, which can cut a tool call off mid-input, and on `schema_enforcement_failed`. A truncated plain text answer, such as `max_tokens` with no tool call, needs no error: the runner returns it as the final message.

```typescript
for await (const messageStream of runner) {
  const message = await messageStream.finalMessage();
  if (message.stop_reason === "refusal") break;
  if ((message.stop_reason as string) === "schema_enforcement_failed") {
    throw new Error("output never matched the schema");
  }
}
```

Turns that carry a tool call should also stop on anything but `tool_use` or `pause_turn`.